**Duplicate tool calls in a long agent run**

Logs from a long-running agent show the same database query early in the session and again much later, a pattern that appeared after the switch to Claude Sonnet 5.6. One possible cause is that the first result was cleared from context without notice and the model went back for it. Claude 5.5 and earlier models were warned before old tool results were cleared, whereas Claude Sonnet 5.6 receives no such warning from the context editing strategy `clear_tool_uses_20250919`.